The role of a message decides which content blocks a Messages API request may hold after a validation change by Anthropic. In `user` messages, a `text` block with a non-empty `citations` array draws a 400 error, whether it sits at the top level or within a `search_result` block. In `assistant` messages, a directly placed `document` block is refused with the same status code. Both errors were introduced by Claude API version `2026-10-21`.